**A teammate swears parallel tool use in Claude Managed Agents is fully released on every cloud. True?**

Wrong on both counts. Parallel tool use (Claude calling multiple tools in one response) has Beta status through Managed Agents, covering all models. It is listed that way for three platforms: the Claude API, Claude Platform on AWS, and Claude Models on Google Cloud (Anthropic managed).

For the other four platforms, the availability listing has no Managed Agents entry and shows only the Messages API. Those four are Amazon Bedrock, Amazon Bedrock (bedrock-runtime), Claude Models on Google Cloud (Google managed), and Microsoft Foundry. Your teammate may be thinking of the Messages API, where parallel tool use is Available for all models on all seven platforms.